**What is "preserved thinking" on Claude Fable 5.1? I trimmed an old message, got no error, and assume I'm safe.**

Don't assume that. Preserved thinking is the rule on `claude-fable-5-1` that editing earlier turns invalidates thinking blocks. Edited history might or might not get a 400, and the scope of enforcement is decided per model, so one passing request guarantees little.

Amazon Bedrock and Vertex AI have a dated rule. The 400 applies to accounts and projects that first used Claude there on or after August 31, 2026. Earlier ones might or might not get it.

A beta with opt-in controls is available on the Claude API, Claude Platform on AWS, Bedrock and Vertex. Availability on Foundry is unconfirmed.